`allowed_hosts`, `path_prefixes` and `headers` are the list fields of a Claude Tag Bundle credential, and each has an entry count. `allowed_hosts` takes 1–100 entries. `path_prefixes` takes up to 8, and each prefix can be at most 128 bytes. `headers`, which belongs to a `bearer` credential, takes 1–16. The Claude Tag API, a beta for Claude Enterprise organizations only, rejects a request outside these counts with `400` and no error code.